**I ran a bunch of Cowork tasks purely on my laptop. With chat and Cowork combined, does everything Claude remembered from those get pooled with the rest?**

It doesn't. In the new Claude experience that merges Claude Cowork and chat, memory from Cowork tasks that ran only on your computer stays with those tasks.

Memory from chats works differently: Claude uses what it remembers from your chats in the tasks it works on for you. Your existing Cowork tasks do carry over, and they sit together with your chats in Recents. This describes accounts that have the merged experience, which is rolling out in stages on Pro, Max, and Ultra plans and is available on Team and Enterprise plans where Chat and Cowork unified is turned on.